An animation shop has spare render machines and wants its asset-cleanup agent to do its work on them. A pipeline developer generates a key for the environment in the Claude Console and pastes it into the machine's configuration, but the machine never manages to authenticate.

The setup is a Claude Managed Agents self-hosted environment, and the process on the render machine is its worker. The shop's account is on Claude Platform on AWS, where Anthropic operates the platform and AWS provides authentication. Environment keys generated in the Claude Console don't work with the Claude Platform on AWS endpoint.

The worker has two valid options. It can authenticate with AWS IAM by signing requests with SigV4, where the service name is `aws-external-anthropic` and the region must match the endpoint URL. Or it can use an API key generated in the AWS Console. The environment key should be removed from the configuration.